`prompt.change` is a mod hook introduced in Claude Code 2.1.300. Claude Code raises it when the text in the prompt box changes without a typed edit. The 2.1.300 changelog lists four such cases: the user recalls a history entry, the prompt box is cleared, an undo happens, or a plugin fills the box with text.